To define a reusable prompt that Claude Code runs as a command, an author writes the prompt in Markdown and may place YAML settings above it, fenced by `---` lines. Those settings, called frontmatter, are optional and include fields like `allowed-tools`, `argument-hint` and `description`. The prompt body may use arguments, reference files and execute bash. This one uses two arguments:

```markdown
---
description: Deploy to environment
argument-hint: [environment] [version]
---

Deploy to $1 environment using version $2
```

This is the slash command file format taught by the command-development skill in the plugin-dev toolkit.